# Incident walkthrough: Claude Sonnet 5.5 reasoning vanished with only 200 responses

This illustrative case concerns a coding agent on the Claude API that replays Claude Sonnet 5.5 `thinking` blocks each turn, with `prefix_mismatch_behavior` set to `"error"` so that edits to earlier history fail loudly.

**What was seen.** Requests kept succeeding, yet some calls ran without the earlier reasoning. The team had assumed that `"error"` covered every lost block, but it covers history edits only.

**First cause: a fallback model.** Some requests went through a server-side fallback to Claude Sonnet 5. Apart from Claude Sonnet 5.5 itself, only Claude Opus 5.5, Claude Fable 5.2, Claude Mythos 5.2, Claude Opus 5.6 and Claude Sonnet 5.6 read its blocks. Any other destination drops them as `model_binding_mismatch` and returns 200.

**Second cause: an unlinked account.** A worker resumed stored conversations under another account. Claude Sonnet 5.5 blocks belong to the account that produced them, or to a linked one, so the blocks were discarded before reaching the model while the request went through. Conversations whose thinking came from earlier models were untouched.

That worker sent no preserved-thinking beta header, which made the drop silent. With the header, the Claude API and Google Cloud Vertex AI report:

```
{"type": "thinking_dropped", "reason": "organization_binding_mismatch", "path": ...}
```

**A rejected fix.** Switching to `"drop_block"` was proposed. The setting has no effect here, because routing between accounts is not a history edit.

**Actions taken.**
1. Resume each conversation under the producing account or a linked one.
2. Send the beta header and log `reason` for each `thinking_dropped` entry.
3. Where continuity matters, route to one of the five models that read the blocks.